Claude Haiku 5.5 is the only Haiku model that can run a memory-curation job in Claude Managed Agents. The Sonnet choices are versions 5.6, 5.5, 5 and 4.6. For Opus, the options are 5.6, 5.5, 5, 4.8 and 4.7, while Fable offers 5.2, 5.1 and 5. Together these make up the model list for dreams, the research preview feature that turns a memory store and past sessions into a reorganized store.